A market researcher wants to rerun an old survey-coding experiment to compare results over time. The lab notebook lists five model IDs, and the researcher hopes to call them again on the Claude API.

None of them can be called there, because all five were retired in 2025. Both versions of Claude Sonnet 3.5, `claude-3-5-sonnet-20241022` and `claude-3-5-sonnet-20240620`, were retired on Oct 28, 2025, so swapping one for the other does not help. Claude Sonnet 3 (`claude-3-sonnet-20240229`), Claude 2.1 (`claude-2.1`) and Claude 2.0 (`claude-2.0`) were retired on Jul 21, 2025.

Those dates cover the Claude API, Claude Platform on AWS, Claude Models on Google Cloud (Anthropic managed) and Microsoft Foundry. Amazon Bedrock and Claude Models on Google Cloud (Google managed) set their own schedules. On the Claude API, the researcher runs a new baseline with a current model such as Claude Sonnet 5.6 (`claude-sonnet-5-6`).